`seps/TEMPLATE.md` is the starting point for a Specification Enhancement Proposal (SEP) in the Model Context Protocol (MCP) project. The author copies it to `seps/0000-<slug>.md`, fills it in, and opens a pull request against the `modelcontextprotocol/modelcontextprotocol` specification repository. The title has the form `sep: <description>`, for example:

```
sep: propose task cancellation
```

Authors who are not members of the `modelcontextprotocol` GitHub organization ask the working group's leads or the sponsor to open the pull request and name them as the author.